When a Claude for Government user finds that their usage allowance is not what they expected, or that they are not allowed to use a particular Claude model, the setting to check is their seat tier, because it determines both. The allowance is visible on the Usage tab, and the tier is listed on the Account tab. A user cannot edit it there and should take the request to the organization's owner.